A home appraisal app has Claude run code over tables of comparable sales. Its developer wrote a wrapper that sends the setup code again and again so that earlier variables exist, and she also wants the app's lookup tools called programmatically.

One version of the Claude API's code execution tool addressed both wishes. As of June 18, 2026, `code_execution_20260120` was the version that added REPL state persistence, meaning that the state of the interactive code session is kept. It was also the minimum version for programmatic tool calling, so an earlier version would not do.

Adopting it meant setting the tool's `type`, with no beta header. This fragment shows only that field:

```json
{"type": "code_execution_20260120"}
```

The version was available on Claude Fable 5, Claude Mythos 5, Claude Opus 4.5 and newer, and Claude Sonnet 4.5 and newer.